**`ANTHROPIC_GOOGLE_CLOUD_PROJECT` in a Create Workspace call**

`ANTHROPIC_GOOGLE_CLOUD_PROJECT` is the environment variable that supplies the Google Cloud project in the curl example for the Claude API's Create Workspace endpoint on Google Cloud (Anthropic managed). The shell expands it inside the URL path, directly after `/v1/projects/`. The next segment is the location, which the example sets to `global`:

```
https://claude.googleapis.com/v1/projects/$ANTHROPIC_GOOGLE_CLOUD_PROJECT/locations/global/claudeOrganization/invoke/v1/organizations/workspaces
```

Both the project and the location are therefore part of the URL of the POST request.